To make a service account a member of a particular workspace and give it a role there, send a POST request to that workspace's `service_accounts` path in the Claude API. Put the workspace's ID in place of `{workspace_id}` in `/v1/organizations/workspaces/{workspace_id}/service_accounts`, and supply the desired `workspace_role` in the body. This operation is named Create Service Account Workspace Member. It authenticates with an `org:admin`-scoped OAuth access token rather than an Admin API key.